**Q: Hi! First time wiring up Zoom Phone. Which OAuth scopes cover outbound calling rules for common areas, as opposed to individual users or sites?**

Common areas form their own outbound calling level in Zoom Phone, with the resource name `common_area_outbound_calling_rule`. The Zoom plugin for Claude includes a granular OAuth scopes reference (in anthropics/knowledge-work-plugins) that maps endpoints to scope strings, and for this level it lists four, shown here with `:master`:

```
phone:read:common_area_outbound_calling_rule:master
phone:write:common_area_outbound_calling_rule:master
phone:update:common_area_outbound_calling_rule:master
phone:delete:common_area_outbound_calling_rule:master
```

The same four exist with `:admin` in place of `:master`. Read covers getting countries and regions and listing exception rules, write adds an exception rule, update changes countries or regions or an exception rule, and delete removes an exception rule.